**Q: In the teacher notes from `k12-check-for-understanding`, would I see diagnoses like "doesn't understand fraction addition"?**

You shouldn't, since Anthropic's skill gives that exact phrase as an example of what is not usable. For each item, Claude describes what each response reveals as observable behavior, meaning what the student writes, draws or circles, rather than as an inferential label. The skill's usable counterpart is "Adds the denominators as well as the numerators." The layout depends on the item format. A multiple-choice item gets one row per choice, and a constructed-response item, where the student produces the answer, gets a description of the expected response types.